A junior developer at a translation agency submits 300 product descriptions to Claude in a single call. The call comes back almost instantly with no translations in it, and he assumes something has broken.

Nothing is wrong. He sent a Message Batch, a group of requests submitted to the Claude API together, and in the Python SDK `client.messages.batches.create()` returns right away, before Claude has answered any requests. Claude answers them later. The batch's `processing_status` field tracks progress: it starts as `in_progress` and changes to `ended` when every request has finished. Most batches finish within an hour, though one can take up to 24 hours. To see the current status, he retrieves the batch by its ID:

```python
batch = client.messages.batches.retrieve(batch.id)
print(batch.processing_status)
```

Once it reads `ended`, he can fetch the results with `client.messages.batches.results()`.